**My connector kept working after token rotation. Do I still need to update it?**

*Hi! I rotated my tunnel's token with the Claude API, never touched the connector, and it's still connected. Can I just leave the old token in place?*

You need to update it. The Rotate Tunnel Token endpoint (`POST /v1/tunnels/{tunnel_id}/rotate_token`) leaves established connections alone, which explains why your connector is still up. The old connector token, however, no longer works for new connections. A connector that is restarted after rotation must use the new value, so give it the `tunnel_token` from the rotation response before its next restart.

Keep in mind that the Tunnels API is in research preview: it requires the `anthropic-beta: mcp-tunnels-2026-06-22` header and may change without a deprecation period.